`cacheScope: "public"` in a Model Context Protocol (MCP) `ListToolsResult` (schema 2026-07-28) declares that the `tools/list` response contains no user-specific data. Any client MAY cache such a response, and so MAY any intermediary, such as a shared gateway or a caching proxy. The cached copy can be served across authorization contexts, which the other value, `"private"`, does not allow.